**Keeping shell values out of the self-hosted Claude Managed Agents server**

On Docker Compose, a self-hosted Claude Managed Agents server can end up making model calls with a base URL, API key, or auth token that came from the operator's terminal. This happens because Compose forwards certain environment variables to the server. To prevent it during an upgrade, remove the three variables before issuing any Compose command:

```bash
unset ANTHROPIC_BASE_URL ANTHROPIC_API_KEY ANTHROPIC_AUTH_TOKEN
```